**SDK-based context compaction and per-turn token usage**

SDK-based automatic context compaction, configured with `compaction_control` in the Anthropic Python SDK (0.74.1 or later), changes how token usage develops over an agent's run. Per-turn usage does not grow linearly. Each compaction event, in which the SDK swaps the conversation history for a summary, brings it down, and the reduction is visible on the turn right after the event. The Claude Cookbook tutorial of November 24, 2025 observed this at both compactions of its support-ticket workflow. That tutorial pointed Opus 4.6 users to server-side compaction, which needs no SDK-level configuration.